**In what order does the speed-to-lead digest show inquiries? Oldest first?**

Not by arrival time. In Anthropic's Small Business plugin, the speed-to-lead skill instructs Claude to put hot leads at the top of the digest, the summary of inquiries given to the owner. The rule in its gotchas file is "Hot first, always, with one instruction attached," and everything else follows. Chronological order is the file's bad example, because the digest exists to get the owner to act. A hot lead that sits fourth in a time-ordered list of seven, the file says, ends up waiting until lunch.